AI Fluency for Scientists (beta) on Claude Academy sets three learning outcomes. By the end of the course, a learner can get help analyzing sensitive data without sharing the data itself. The learner can also ask for answers that are checkable, meaning that the code, the assumptions and the sources are shown. The third outcome is handing off a whole workflow to an AI and testing whether the result can be trusted.